Generating a slide deck through the Claude Messages API takes five arguments in Python: a model, a token limit, a container, the messages, and a tools list. Below, `claude-opus-5-6` gets `max_tokens=4096`, a user request about renewable energy, and the mandatory code execution tool.

```python
client = anthropic.Anthropic()

response = client.messages.create(
    model="claude-opus-5-6",
    max_tokens=4096,
    container={
        "skills": [{"type": "anthropic", "skill_id": "pptx", "version": "latest"}]
    },
    messages=[
        {"role": "user", "content": "Create a presentation about renewable energy"}
    ],
    tools=[{"type": "code_execution_20250825", "name": "code_execution"}],
)
```

The entry inside `container` selects `pptx`, Anthropic's pre-built Agent Skill for presentations.